**Two advisor timings that matter for agents**

The advisor tool on the Claude Messages API (`advisor_20260301`, beta) lets an executor model consult a stronger advisor model. On coding and agent tasks it yields higher intelligence at similar cost when it cuts total tool calls and conversation length. Two timings drive the improvement. The first is an early call, placed once a few exploratory reads are in the transcript. The second, for difficult tasks, is a final call after file writes and test outputs are in the transcript.